**Statute of limitations and laches templates (claim-chart skill)**

Statute of limitations and laches each have a baseline entry among the affirmative defenses in the claim-chart skill's element templates, found in Anthropic's claude-for-legal repository. The limitations defense has three elements: the applicable limitations period for the claim, accrual on a specific date (with any discovery-rule or tolling analysis), and a complaint filed after the period ran. Laches, labeled an equitable defense, has two: unreasonable delay by the plaintiff in asserting the claim, and prejudice to the defendant caused by the delay. Both lists yield to the controlling pattern instruction or statute.